Several months ago, an M&A paralegal named Yuki added a handful of tools built by other practitioners. She now suspects that their authors have published improvements and would rather not look through each GitHub repository by hand. The legal-builder-hub plugin, part of Anthropic's anthropics/claude-for-legal repository, has a command that checks for updates:

```
/legal-builder-hub:auto-updater
```

It shows which installed skills have newer versions in their source registry, meaning the GitHub registry that each community skill came from. The plugin's README says that the hub treats every update, like every install, as a trust decision. Yuki also has an update preference in her configuration, notify vs. manual, which the plugin's cold-start interview names as one of the settings most commonly tweaked later.